A cinema group's C# service calls each of its regional Claude organizations separately to total costs per project, then stitches the answers together. The developer wonders whether one call from the top could replace the loop.

It can, under one condition. A parent organization's key reports across its child organizations on the Claude usage and cost endpoints (beta, header `analytics-usage-cost-2026-08-24`). With that key, grouping on `claude_project_id` gives one row per project, and filtering on `claude_project_ids` keeps only named projects. In C#, those parameters are `GroupBy` and `ClaudeProjectIds`. The URL forms are:

```
group_by[]=claude_project_id
claude_project_ids[]=claude_proj_...
```

The condition is that every organization the request reads has access to project tags. If even one lacks access, the request returns a `400` error. Grouping by project with a parent key is also limited to daily or unset time buckets, 31 days, and no other dimension such as `model`.